**How to check scope enforcement in Keycloak for Claude Managed Agents**

In a Keycloak realm set up for a self-hosted Claude Managed Agents deployment, each of the MCP server's scopes has a client scope with one realm role assigned, and an agent's user holds only the roles of that agent's scopes. Two tests look at scopes from different sides.

**The operator's scope test.** This is among the tests for accepting grants that must be run before the realm is used. The deployment's operator adds the scope `roles`. A correct realm responds with `invalid_scope`.

**The role removal test.** It uses a test agent whose user starts with the role of every scope. For a realm with three roles, run these steps three times:

1. Remove one role from the test agent's user, and leave the others in place.
2. In a new session, with a vault credential that has every scope, call a tool that needs that role.
3. Confirm that the session's deployment log contains `did not accept`.
4. Restore the role, and confirm in another new session that the same call works.

Of all the realm's test changes, role removal alone can't stop any agent.

**When to run it again.** Repeat the role removal test after a change to roles. That includes adding a scope after the first setup, once its role has been assigned to any users that its agents already have.

**If either test fails.** Fix the check that failed and then repeat every test of the realm. Rerunning only the failed one isn't enough. Delete the test agent's user when you finish, because whoever can start its sessions has every scope.